Ravi maintains monitoring for an online shop. Responders want each alarm to say what broke, on which machine, and in which part of the system, and he needs to know where those details go.

They go in the `payload` object of a PagerDuty Events API v2 `/v2/enqueue` event. The pagerduty-api skill in claude-tag-plugins lists eight fields: `summary` (brief text shown in the PagerDuty UI), `source` (a hostname or system identifier), `severity`, `timestamp`, `component`, `group`, `class` and `custom_details` (arbitrary JSON).

```json
"payload": {
  "summary": "Brief text shown in PD UI",
  "source": "Hostname or system identifier",
  "severity": "critical",
  "timestamp": "2024-01-01T00:00:00Z",
  "component": "database",
  "group": "prod-us-east",
  "class": "high_latency",
  "custom_details": {"arbitrary": "json"}
}
```

Ravi writes the short description in `summary` and the hostname in `source`. Extra data that fits no named field can go in `custom_details`, because it accepts any JSON.